Every Office host that will run the Claude Office add-in gets its own manifest, and every manifest is validated after it is built:

```bash
npx -y office-addin-manifest validate manifest.xml
npx -y office-addin-manifest validate manifest-outlook.xml
```

The files hold the org-wide settings, passed as `<key>=<value>` pairs after a host name and an output file, for example `node "${CLAUDE_PLUGIN_ROOT}/scripts/build-manifest.mjs" outlook manifest-outlook.xml <key>=<value> ...`, or `office manifest.xml` for the other host. That script ships with the `claude-for-msft-365-install` plugin.